The Agent Battle event server, in the `agent-battle/event` directory of anthropics/cwc-workshops, runs on a developer's machine with npm and Node:

```bash
cd event && npm install && node server.mjs
# cast view:    http://localhost:8888
# admin panel:  http://localhost:8888/admin   (no keys set = open access)
node test/smoke.mjs   # full API/relay/MCP test suite
```

The cast view, which is the leaderboard page meant for the projector, appears on port 8888, and the admin panel at `/admin` is open to access when no keys are set. The last command runs the complete test suite for the API, relay and MCP.